**Session handling in Claude Code: before and after 2.1.257**

Five behaviors around resuming, forking, browsing and tidying sessions changed in Claude Code 2.1.257. The table sets the earlier behavior beside the new one.

| Feature | Before 2.1.257 | From 2.1.257 |
|---|---|---|
| `claude --resume <session-id> --bg` | Silently started a copy | Continues the session under its own ID when nothing is running it; a copy is announced |
| `/fork` worktree briefing | Delivered as a system-prompt change | Delivered as a message, so the new background session keeps the original prompt cache |
| `/btw` history keys | `←`/`→` | `Shift+←`/`Shift+→`, or `[`/`]` |
| `--effort` and a new model's default-effort hold | Lifted the hold permanently | Lifts it for that session only |
| VS Code session action | "Delete session" | "Archive session" |

The `/btw` command is for side questions. Its new keys step through the recent ones and then return to the live answer.

Effort gained a second session-only control in the same release: `s` in `/effort` changes effort for the current session alone, matching `/model`. An effort chosen on claude.ai for a Remote Control session now takes effect while the hold is in place.

In the VS Code extension, an archived session moves into a collapsible group called "Archived sessions" at the bottom of the list, where an Unarchive action is available. The extension also added a model pill to the input footer. It shows the current model and opens a picker with an Effort row and a "More models" page.